`model`, `usage` and `stop_reason` are three fields that an eval runner for a Claude app should record for every case. The runner is the script that sends each test input through the app and saves the result. With these fields stored per case, the eval report can derive cost and flag truncated outputs. When they are missing, the report can do neither.